Ingrid is choosing a library for her company's Model Context Protocol (MCP) server. She read about an optional add-on to the protocol, searched the SDK she prefers, found no trace of it, and started drafting a bug report calling the SDK non-conformant.

The absence is not a conformance defect. MCP SDKs can choose to implement extensions, which are optional additions beyond the core protocol, but doing so is not required for protocol conformance. SDK maintainers have full autonomy over which extensions they support, so two SDKs can differ.

To find out what an SDK offers, Ingrid should check its documentation: an SDK that supports extensions should list the supported ones there. Even when the extension she wants is on that list, it is disabled by default and she has to opt in explicitly.